**Q: I built my plugin strictly to the general plugin format, so it should upload to Claude for Government without changes, right? It bundles a few screenshots.**

Not necessarily. Claude for Government accepts a narrower format than the general plugins reference describes, so a package that follows only the general reference can be rejected.

Your screenshots are a problem. Apart from an optional `icon.png` in `.claude-plugin/`, everything in the package must be text in UTF-8. The accepted text formats are `.md`, `.txt`, `.json`, `.yaml`, `.yml` and `.csv`, and root files such as `LICENSE` are also allowed. Any other file type, anywhere in the package, is rejected. Take the images out before you upload the package on the **Plugins** card.